A change to a user profile's Google-managed data controls shows up in the Compliance API activity feed returned by `GET /v1/compliance/activities`. The record gives the tagged ID of the affected profile in `user_profile_id`. An `updates` array of objects can accompany it, but that field is optional and may be absent. The activity's type is `platform_user_profile_google_managed_data_controls_updated`.